Before signing, an in-house M&A lawyer kept a checklist of everything needed to close, and several entries were marked to be finished afterward. Some are already partly done. She doesn't want to retype them into a new post-closing plan and lose track of where each one stands.

The integration-management skill, part of the corporate-legal plugin in Anthropic's claude-for-legal repository, carries those entries over. During `--init` it directs Claude to read this file if it exists:

```
~/.claude/plugins/config/claude-for-legal/corporate-legal/deals/[code]/closing-checklist.yaml
```

A closing checklist generated by the plugin's M&A cold-start skill is inherited automatically from that path. Every item marked as post-closing becomes a workplan item in the Day 1 or Day 30 phase, and it keeps the status it had on the closing checklist. Those items appear pre-populated when the phased workplan is built.